Before writing a script that edits which plugins a Bundle loads for Claude in Slack, check the organization's plan: only Claude Enterprise organizations can use this interface. It is also a beta feature, identified by the beta header `experimental-claude-tag-2026-10-21`. The interface in question is the Claude Tag API, and Bundle plugin management is one part of it.